Midway through a booking tool call, Aisha's Model Context Protocol (MCP) server needs to ask the user which date they prefer. Her earlier code sent its own request to the client with `elicitation/create`. She is now targeting MCP specification revision 2026-07-28.

That revision introduced Multi Round-Trip Requests (MRTR), which replaced server-initiated requests such as `roots/list`, `sampling/createMessage` and `elicitation/create` (SEP-2322). Under MRTR, the server answers the client's request with an `InputRequiredResult`, marked `resultType: "input_required"`. Its `inputRequests` field carries the requests for the additional information the server needs to process the call. The client gathers that information and retries the original request, supplying it in `inputResponses`. Aisha's server therefore returns the date question inside `inputRequests`, and finishes the booking when the retry arrives with the user's choice in `inputResponses`.